A logician's laptop terminal closed overnight in the middle of a long proof attempt, and in the morning his instinct is to reopen Claude Code and type "please continue." For Anthropic's math-proof plugin, that is the wrong move. When a run of `/math-proof:solo` or `/math-proof:siege` stops, whether from an error, a closed terminal, a usage limit or Ctrl-C, the fix is to give the same `/math-proof:…` line again in the same directory, not a free-form message. If he began with `/math-proof:siege problem.md`, he enters exactly that again. Repeating the command reloads the skill's instructions and permissions. The run then continues from its run folder, where everything it wrote was kept, using the settings it started with.